**We just got Inference hooks running at our Claude Enterprise org, and I'd love for people to see why they were blocked. Can my server pass along a message, and how long can it be?**

Yes, put it in `deny_reason` in the JSON verdict that your AI security server returns to Anthropic. The field accepts a string or null, up to 500 characters, and anything longer gets truncated.

```json
{
  "action": "deny",
  "deny_reason": "This request matched a rule in your organization's policy."
}
```

When `action` is `deny`, the end user sees that text. File frames, the requests Anthropic sends for file checks, are the exception: there the message might never reach the user. On an `allow` verdict the field is ignored, so it can't carry a warning on a request that you let through.